The PlanetScale plugin for Claude has two parts. One is an authenticated MCP server for reaching PlanetScale databases. The other is a set of what its marketplace listing calls expert database skills, covering four systems: MySQL, PostgreSQL, Vitess and Neki. Neki is the name of PlanetScale's sharded Postgres offering.